Three things need to be in place for a Flutter app that uses the Zoom Video SDK. A backend service has to generate the Video SDK JWTs, meaning JSON Web Tokens. The native iOS and Android setup must match the package's expectations, and the installed Flutter and Dart toolchain must be compatible with the version of the wrapper in use. These are the "core prerequisites" named in the Flutter setup guide of the Zoom plugin, a partner-built Claude plugin.